**Q: There's an MCP server in my Claude Code setup whose name begins with "claude.ai " and I can't delete it. I assumed anything listed there was removable like the servers I added myself.**

That entry is a different kind of thing. In Claude Code, MCP (Model Context Protocol) server names that start with "claude.ai " (note the trailing space) are claude.ai connectors, and Claude Code can't remove them. You may see either of these messages:

```
Names that start with "claude.ai " are claude.ai connectors, which Claude Code can't remove
claude.ai connector, Claude Code can't remove it
```

Retrying the removal won't help. What you want instead is disabling claude.ai connectors, which is the topic Claude Code's error reference sends these messages to.